After a Claude app eval has run, its results need a report, and writing a custom HTML index is the wrong route. The claude-api skill offers a full builder and a lite builder that take identical input, the flow directory at `.claude/hillclimb/<flow>/`, and emit an identical `trajectory/scores.tsv`. Their location in the skill is `shared/evals/report/`, and their names are `build-report.mjs` for the full viewer and `build-report-lite.mjs` for the lite one.